A wedding-planning app gives couples a "remove this plan" button. The developer wired it to clear the app's own database row and assumed the agent's conversation on Claude Platform would vanish by itself once the work ended.

It won't. In Claude Managed Agents, sessions are stateful resources, and their transcripts persist until you delete them. For the button to remove everything, it must delete the transcript too.

Two other status details belong in the app's design notes. Claude Managed Agents is in beta, under the beta header `managed-agents-2026-04-01`. It is also not eligible for zero data retention (ZDR). The single exception is self-hosted Managed Agents, where you run the whole service yourself, under Legacy ZDR. Running only the tools on your machines through a self-hosted sandbox doesn't alter how long conversation history is kept.